**Q: What happens if I run the ip-legal invention-intake skill without giving it a disclosure?**

The skill in Anthropic's claude-for-legal repository can be run with no argument:

```
/ip-legal:invention-intake
```

When nothing is pasted or uploaded, it has Claude ask seven intake questions in one batch rather than one at a time:

1. What is the invention?
2. What problem does it solve?
3. How does it differ from what existed before?
4. Who invented it, and when?
5. Has it been publicly disclosed? If so, when and where?
6. Is it in use or planned?
7. What technology area is it in?

Claude is then told to wait for the answers before screening the invention.